**Three organization settings that switch off Claude's simulator tools**

An administrator can leave Claude Code Desktop on macOS without its simulator tools by setting `disableMobileSimulatorTools`, by setting the `allowedWorkspaceFolders` policy on the Mac, or by requiring the sandbox in managed settings. The last two take effect from Claude Desktop v5.1231.0. Members then see "Claude's iOS Simulator tools are turned off by your organization." in the public beta simulator pane. Restoring the tools takes the administrator removing every such setting in use. For a required sandbox, `allowMobileSimulatorToolsOutsideSandbox` is an alternative, though builds and apps started by those tools then run unsandboxed on the Mac.